**The `system` parameter as a role description**

`system` is the parameter of `client.messages.create` (Anthropic Python SDK) through which the March 2024 Claude Cookbook tutorial on RAG with Claude and MongoDB assigns a role to `claude-opus-5-5`. Its text tells the model to act as a Venture Capital Tech Analyst with access to tech company articles, and to use the information it is given to provide advice. The string appears as below, including the spelling "Captital".

```python
system="You are Venture Captital Tech Analyst with access to some tech company articles and information. You use the information you are given to provide advice.",
```